**Q: I opened one of my Claude Code background sessions and it gave up after a few seconds, saying the session "isn't responding." What triggers that?**

That message appears when the background service accepted your request to open the session, but no output arrived for about ten seconds. Claude Code takes the silence to mean that the process relaying the session's terminal can't deliver output, so it ends the attempt instead of leaving you waiting. In agent view, the footer then offers a restart:

```text
Press enter again to restart this session — it isn't responding (its conversation is saved and resumes).
```

From a shell, `claude attach <id>` prints the cause and exits. Both messages tell you the conversation is saved, so a restart picks it up again.